**Q: I've used a few BI tools. My understanding is that Rill projects are defined in code. Is that correct?**

Yes. The Rill plugin's listing in the Claude marketplace describes Rill as a code-first business intelligence (BI) tool. According to that listing, a project is built from resources written in YAML and SQL, and those resources are organized as a declarative DAG, meaning a directed acyclic graph. The listing names six resource types that the plugin teaches an agent about: models, metrics views, canvas dashboards, explore dashboards, connectors and themes. The plugin's skills load automatically when someone works on Rill project files.